Security and fast model testing shaped how AppFolio decided to run Claude. "The security part is very important, as well as being able to test models quickly," said Christfried Focke, the company's Chief Scientist, in an Anthropic case study. The service AppFolio picked lets it try new models on their release day, according to Focke, who called it an essential part of development at the company. That service is Amazon Bedrock.